# FAQ: odd inputs in the daily Security posture check (Claude Compliance API)

The check compares attestation activities stored from the Activity Feed with current results from the Security posture endpoint.

**An activity has an `action` we have never seen. Does it count?**
Only `attested`, `changed`, `renewed`, `cleared`, and `lapsed` take part. Exclude anything else from the whole check, and raise one review flag for each new `action` value.

**How do we handle `mdm_cowork_required_organization`?**
Treat an activity naming it as an activity for `mdm_chat_required_organization`.

**We hold activities for a control that the response omits. Can we mark it Passed?**
No. There is nothing to compare, so report the control as not in the response and never as `passed`.

**Which entries are skipped?**
Those with `status` `descriptive`, `not_applicable`, or `not_evaluated`. A run showing `not_evaluated` does not count for that control.

**The endpoint shows an attestation that our store cannot explain. What now?**
If you have no activity for the control, or every one predates `attested_at`, the verdict is Look into (row 10). Apply the placeholder rules; a placeholder is a record, separate from stored activities, that stands in for what one side lacks.

**Our newest activity is `changed`, the attestation is `null`, and no earlier decision-table row applies. Why?**
Most likely the attestation was cleared. The same reading holds for `attested` and `renewed`. Store a placeholder and flag it for review once.

**What if a combination matches none of the specific rows?**
Row 17 catches it as a Look into, and the action is a single review flag.